**Bad skill descriptions in Anthropic's skills guide**

"The Complete Guide to Building Skills for Claude", published by Anthropic, shows three bad examples of the description field, the SKILL.md frontmatter entry that must say both what a skill does and when to use it. Each carries a label for its flaw: one is too vague, one is missing triggers, and one is too technical with no user triggers.

```yaml
# Too vague
description: Helps with projects.

# Missing triggers
description: Creates sophisticated multi-page documentation systems.

# Too technical, no user triggers
description: Implements the Project entity model with hierarchical relationships.
```